What the MCP server expects, and whose identity the agent should use, point to the right credential type in a Claude Managed Agents (beta) vault. An OAuth 2.0 server such as Slack's takes `mcp_oauth`. A server happy with one fixed token takes `static_bearer`. If the agent should call an OAuth-protected server under its own identity and not a user's, with no token for you to store, choose workload authorization grants, `wag`. Each is keyed by `mcp_server_url`, and injection happens automatically upon connection to that URL at session runtime.